**Our procurement portal has no API and the CRM sits behind SSO. Is there any way to have Claude work in those?**

Use Claude in Chrome. It lets Claude operate websites in the Chrome browser, and vendor portals and customer systems are among the things it suits. That includes a procurement portal without an API, a CRM behind single sign-on, and a customer support tool where every ticket has to be triaged. Claude navigates the portal, pulls what you need, and acts on it the way you would. The sign-in is your job: Claude can't log in for you, so authenticate in your browser first and it will work in that session. By default it asks before sensitive actions, and you approve or deny each one.